Kwame's recipe app needs each ingredient line turned into a small JSON object. His Claude prompt explains the field names, the nesting and the number format in long sentences, and he keeps discovering details he forgot to mention.

Examples are especially valuable when Claude has to produce structured output such as JSON objects or detailed reports. Rather than only describing the format, the prompt shows exactly what good output looks like. Kwame adds a sample line and the finished object, wrapped in XML tags:

```
Here is an example input with an ideal response
<sample_input>
2 cups flour, sifted
</sample_input>
<ideal_output>
{"item": "flour", "amount": 2, "unit": "cups", "note": "sifted"}
</ideal_output>
```

For a detailed report, he would place a complete model report inside `<ideal_output>` in the same way.